Tools that return bulky output, such as the results of a document search, are the ones whose results benefit most from caching across later Claude API calls. When such a tool runs under the tool runner (the beta SDK helper that automates the tool-use loop), the developer marks its result for prompt caching by adding `cache_control`. In Python, where `block` is a `tool_result` dictionary, the assignment is:

```python
block["cache_control"] = {"type": "ephemeral"}
```